**I want people to type a slash command to get a monthly summary from my Claude plugin. How do I define it, and does typing it work in every app?**

Add a single Markdown file under `commands/` with a `description` in its frontmatter:

```markdown
---
description: Summarize this month's expense reports
---

List this month's expense reports with their totals and approval status, then summarize them in three sentences.
```

How it runs depends on the app. In Cowork and Claude Code, a person types the command's name, such as `/expense-reports:summarize` for a plugin named `expense-reports`. Chat handles it differently: the command loads as a skill there, and Claude applies it when the task fits. Your chat users still get the behavior, with Claude judging when it's relevant.